The Procure to Pay template, found in the sox-testing skill of the finance plugin in Anthropic's knowledge-work-plugins repository, sets out five steps for testing procurement and accounts payable controls under SOX. The steps are to verify purchase order approval and authorization limits, confirm the three-way match of purchase order, receipt and invoice, test vendor master data change controls, verify payment approval and segregation of duties, and test duplicate payment prevention controls. The skill gives no audit or legal advice, and qualified financial professionals should review its testing workpapers before they are used in audit documentation.